**Q: I've cleaned up plenty of bad merges. Without an API to search, how does crm-autopilot decide which person an email belongs to in its lightweight CRM?**

It matches a row. The crm-autopilot skill in Anthropic's Small Business plugin calls this the only real difference between its lightweight CRM, built for owners with no CRM, and its HubSpot path: resolving a contact means matching a row rather than searching an API. The skill tells Claude to match on email address first, then on name and company. When the match is ambiguous, Claude is to ask the owner rather than guess, because a wrongly merged row is harder to unpick in a spreadsheet than in a CRM.